A dealership owner keeps watching her staff lose hours to writing ads, describing cars and sending the same kinds of follow-up messages. She wants to know whether any large supplier in her industry has put generative AI to work on these chores. Cox Automotive has. Anthropic's customer case study describes it as the world's largest automotive services and technology provider and reports that it uses Claude in Amazon Bedrock, the AWS service through which it accesses Claude models, to generate tailored content across its portfolio of software solutions. The stated aim is to help dealers and consumers save time on marketing, vehicle merchandising and routine communications. The case study names three products that use Claude: VinSolutions CRM for personalized emails and texts, Autotrader Private Seller Exchange for used vehicle listing descriptions, and Dealer.com managed services for dealer blog posts and landing pages.